The Computer use setting for Claude Desktop also controls apps and folders in Claude Duet for Mac for an organization. It is off by default. An Owner or Primary Owner turns it on in Organization settings > Capabilities > Claude Desktop > Computer use. If it is already on for Claude Desktop, it is on for Claude Duet too. Members with a custom role also need the Computer use permission, and each member still chooses whether to use it. Computer use in the Mac app is in beta.